**I'm on Windows and want Claude Code to open apps and click around my screen. I heard that's Mac-only. True? My colleague on Ubuntu is curious too.**

It's only partly true. The feature is called computer use, and its platform support depends on which form of Claude Code you run. In the CLI, you enable it via `/mcp` on macOS. The Claude Desktop app offers app and screen control on both macOS and Windows, so you can use it from the desktop app.

Your colleague is out of luck for now: the Linux desktop app, which is in beta, doesn't have Computer Use yet.